Switching off **Allow for your organization**, in the claude.ai **Data and privacy** settings, stops every Inference hooks check for a Claude Enterprise organization and makes the feature's settings unavailable until the switch is on again. The endpoint configuration, custom headers and signing secret survive, just as they do when only **Enforce verdicts** is off. Switching it back on clears a tripped circuit breaker and forces **Enforce verdicts** off, so inspection does not resume until you turn enforcement on yourself.